**Q: What is Claude supposed to do when an m5-onboard run stalls at the flash step?**

The m5-onboard skill, part of the cwc-makers plugin, requires Claude to stop and relay the physical steps. The trigger is `Enter download mode` appearing in the monitored log, or the script appearing to wait at the FLASH stage. Claude must tell the user, in its own words, to hold G0 on the back of the Cardputer, briefly press and release RST, and release G0 about a second later.

Until the user confirms that the screen is dark, the skill forbids moving on, retrying the script or attempting a software workaround, because the flash will not start otherwise. Any later `Manual reset` prompt gets the same treatment: Claude relays the step and waits.